How long should the options list be when the owner of a catering business asks what could make her quote-drafting tool respond faster? Her freelance developer, who built the tool on the Claude API, worries about looking lazy. He starts adding every idea he has ever heard of, including several that touch steps where the tool spends almost no time.

Padding of this kind is a failure mode in Claude API latency work. A report is limited to the handful of things that bear on the decision, and the minor entries make that handful harder for the owner to find.

He keeps an item if it could change what she chooses and removes it otherwise. One warning applies to the trimming: hiding what wasn't tried is also a failure. An option that matters and hasn't been tested stays in the list, marked as untested.